`blockReadsOutsideWorkingDirectories` is a Claude Desktop setting for third-party (3P) deployments, added in v1.46388.1 on 2026-09-04. It restricts Code sessions to reading files inside two places: the session folder and the folders in `allowedWorkspaceFolders`. With the restriction applied, file tools refuse reads anywhere else, and sandboxed shell commands lose access to the home directory.